`ZOOM_AUTH_CODE`, `ZOOM_ACCESS_TOKEN` and `ZOOM_REFRESH_TOKEN` appear under the heading "Runtime-only values" in the OAuth environment variables reference of the Zoom plugin for Claude, a partner-built plugin in Anthropic's `knowledge-work-plugins` repository. The reference lists them apart from its table of standard `.env` keys, such as `ZOOM_CLIENT_ID`. Its instruction for all three is: "Generate these at runtime and keep in secure storage."